`scrna_integration.md` is a reference file in the scvi-tools skill of the bio-research plugin, which Anthropic publishes in the GitHub repository `anthropics/knowledge-work-plugins`. Its path is `bio-research/skills/scvi-tools/references/scrna_integration.md`, and its title is "scRNA-seq Integration with scVI and scANVI". The file covers batch correction and dataset integration for single-cell RNA-seq (scRNA-seq) data. It works with two models: scVI, which is unsupervised, and scANVI, which is semi-supervised and makes use of cell type labels.